A sound engineer has heard that some neurodiverse clubgoers feel unusually at ease on certain dance floors, and he wonders whether anyone is studying it. Work on the "State of Electronic Music" report raised this subject. David Boyle, founder of Audience Strategies, said in Anthropic's case study, "Claude helped us uncover a previously unexplored therapeutic dimension of electronic music." Claude found it by connecting two strands of material: comments about neurodiverse communities gravitating toward electronic music, and discussions about sound system experiences. According to the case study, those insights led to new research initiatives exploring how specific BPM (beats per minute) ranges may create uniquely supportive environments for neurodiverse individuals. The link is framed as a possibility under exploration, and the case study reports no results from that research.